Serious vulnerabilities that traditional reviews overlooked for long periods were, according to Anthropic, already within reach of publicly available models less capable than Claude Mythos Preview. Anthropic did not see the speedup as belonging to attackers alone, since defenders who take up AI tools to secure their own systems can also move faster. The company set out both points in its post "Preparing your security program for AI-accelerated offense."